**How to fetch skill usage for a Claude Enterprise organization**

Before calling the beta Get Skill Usage endpoint, confirm two prerequisites: the organization is on a Claude Enterprise plan, and the API key has the `read:analytics` scope.

**Step 1: Make the basic request.**

```bash
curl https://api.anthropic.com/v1/organizations/analytics/skills \
    -H 'anthropic-version: 2026-10-21' \
    -H "Authorization: Bearer $ANTHROPIC_API_KEY"
```

**Step 2: Read the top level.** The JSON body has two keys. `data` is an array of skill rows, sorted by skill name. `next_page` is an opaque cursor for the following page, and it is null once no results remain.

**Step 3: Find the per-product counts.** Claude.ai chat activity is counted in conversations, so `chat_metrics` contains `distinct_conversation_skill_used_count`. The other surfaces are counted in sessions: `claude_code_metrics` and `cowork_metrics` each contain `distinct_session_skill_used_count`, and so do the four Office Agent objects `excel`, `outlook`, `powerpoint` and `word` nested inside `office_metrics`.

**Step 4: Break results out per member.** Rows from the basic request have no `user_id`. That field, a tagged identifier such as `user_...`, is present only when the request groups by it:

```bash
curl -g "https://api.anthropic.com/v1/organizations/analytics/skills?date=2026-10-01&group_by[]=user_id" \
    -H 'anthropic-version: 2026-10-21' \
    -H "Authorization: Bearer $ANTHROPIC_API_KEY"
```

The `-g` flag stops curl from interpreting the square brackets. Grouped responses paginate through `next_page` just as ungrouped ones do. Data is typically available with a 1-day lag, and `date` can be no earlier than 2026-01-01.